A university's platform team runs an inventory crawler that sleeps a fixed 30 seconds whenever it is told to slow down. The developer picked that number by guessing and wants something better.

The Plugins API for Claude Enterprise organizations supplies the wait time. A request over a rate limit returns `429 Too Many Requests` with a `retry-after` header, which gives the number of seconds to wait. The crawler should read that value, sleep that long, and retry.

Responses also include `anthropic-ratelimit-requests-*` headers that describe the limit that applies. On marketplace validation, the check of marketplace content before connecting it, the headers describe its 10-per-minute limit. On a `429`, they describe whichever limit refused the request. Validation is subject to both the 10-per-minute limit and the 300-per-minute read limit, so logging these headers on a refusal shows the team which one it reached.